**Getting a receipt for a Claude plan payment**

A subscriber who needs the receipt for a Claude Pro, Max, or Ultra payment can open it inside Claude, provided the plan was bought on the web. The route starts at the initials or name shown in the lower left corner, which opens a menu containing "Settings". From Settings, the subscriber moves to Billing. Each invoice there has a "View" button beside it, and the invoices are listed in the Invoices section. App store subscriptions are the exception, because Apple or Google Play manages those receipts.